**Should I set my own SSL components on the Anthropic Java SDK client?**

*I usually configure a socket factory and trust manager explicitly on every HTTP client I build. Where do those go for the Claude API, and is it recommended?*

The builder supports them, but most applications should not call these methods. The system defaults include special optimizations, and those can be lost if you modify the implementations. If your application does need its own HTTPS/SSL configuration, `AnthropicOkHttpClient.builder()` offers three methods:

```java
import com.anthropic.client.AnthropicClient;
import com.anthropic.client.okhttp.AnthropicOkHttpClient;

AnthropicClient client = AnthropicOkHttpClient.builder()
    .fromEnv()
    .sslSocketFactory(yourSSLSocketFactory)
    .trustManager(yourTrustManager)
    .hostnameVerifier(yourHostnameVerifier)
    .build();
```

The three `your...` variables are placeholders for objects that you supply. If habit is your only reason for setting them, leave the calls out and keep the defaults.